**Q: I assumed I'd have to upload our playbook again and re-explain everything to Claude for each new contract. True?**

You can avoid that. After you add your contract review working folder in the Claude desktop app, save it as a project. The working folder is the one on your machine that holds the incoming contract and the playbook, which you select with **+ Add folder**. Once it's saved as a project, your playbook, instructions and memory stay attached. When the next contract arrives for review in Claude Cowork, you don't need to re-upload them.